A law firm's tooling developer is asked for a report of every folder touched on a paralegal's laptop during an afternoon of Cowork use. He plans to derive it from the session transcript.

The transcript cannot give a complete answer. For local sessions in the Compliance API (Claude Enterprise), Anthropic records the conversation on the server side, as the client's requests arrive at the Claude API. No software is installed on the laptop, and nothing is gathered apart from the requests the client was already sending.

The result shows what Claude was asked to do and what it sent back; it is not a record of events on the device. File and network activity appears only where a tool call or tool result mentions it. A local file that the session never sent to the API leaves no trace, so his report should be titled and scoped accordingly.